**One credential for five dealerships**

An auto dealer network has five organizations under one parent organization, and a single script reads from all of them. The developer who has to renew the script's secret wants to know where a credential with that reach is issued.

Replacing an Admin API key that reads other organizations follows the rules for keys under Centralized Management. A key that works across all organizations under a parent is created on the API keys page of admin.claude.com (https://admin.claude.com/api-keys), under **Identity and access**.

Two conditions apply. The parent organization must be enrolled in Centralized Management, and it must include a Claude Enterprise organization. If either is unmet, the network creates a key in each organization instead.

The required role depends on the scopes. Compliance API scopes need a parent organization owner, and a key with only group scopes needs a parent organization owner or admin.